The bill for a Claude app goes up after the team tries another effort level, and the obvious reading is that the model is simply costlier at that setting. The same misreading can follow a model swap. Either change may have broken a prompt cache that worked before, in which case the regression has a caching cause even though it looks like model behavior. This pattern is called silent invalidation, and it is the way Claude prompt caching most often fails.